# Worked Example: Reading the eSentire Result

Anthropic's December 9, 2025 article on enterprise AI agents, which summarizes the 2026 State of AI Agents Report, includes a result from the cybersecurity company eSentire. This example breaks the claim down and sets it beside two survey findings.

**Step 1: State the claim.** According to Anthropic, eSentire compressed expert threat analysis from 5 hours to 7 minutes, and its AI-driven analysis aligned with the company's senior security experts 95% of the time.

**Step 2: Put the times in one unit.** Five hours is 300 minutes. Moving from 300 minutes to 7 removes 293 minutes.

**Step 3: Identify what the percentage measures.** The 95% figure is a rate of alignment with eSentire's own senior experts. Speed and alignment are two separate measures in the claim, and a faithful summary keeps both.

**Step 4: Compare with the overall pattern.** Anthropic and the research firm Material surveyed over 500 technical leaders. Anthropic said the findings showed organizations shifting from simple task automation to complex, multi-step workflows spanning teams and business functions.

**Step 5: Add the finding about people.** In the same survey, nine in 10 leaders said agents were changing how their teams work, with employees giving more time to strategic activities, relationship building and skill development rather than routine execution. That finding describes the surveyed leaders as a group and is not a statement about eSentire's staff.